To work out the purpose of a fillable form field, Claude looks at PNG images of the PDF's pages, and Anthropic's pdf skill instructs it to convert the field's bounding box from PDF coordinates to image coordinates when doing so. The boxes being converted place y=0 at the bottom of the page and list their edges in this order:

```
[left, bottom, right, top]
```

These boxes are the `rect` values in the JSON field list produced by `extract_form_field_info.py`, a script in the anthropics/skills GitHub repository.